Contentful MCP, a plugin in the Claude marketplace for managing Contentful content from Claude, lists several tools that work on entries and assets. The entry tools include `create_entry`, `append_entry_field`, `archive_entry` and `delete_entry`. For assets, the list includes `archive_asset` and `delete_asset`, and it also names `create_upload_session`. Space admins control which tools are available to AI clients.